**inventory-planner: data sources**

In Anthropic's Small Business plugin, inventory-planner prefers Shopify for sales and inventory levels, and Square and NetSuite work the same way. Connectors are optional. The fully supported fallback is a CSV of sales history plus a stock-on-hand count, supplied either as two files or as one file holding both. This path works with zero connectors and gives the same output. The skill notes that many businesses count stock on a clipboard and accepts that as a legitimate input.